Claude Code's keybindings file (`~/.claude/keybindings.json`) uses these names for special keys:

* `escape` or `esc` for Escape
* `enter` or `return` for Enter
* `tab` for Tab
* `space` for the space bar
* `up`, `down`, `left` and `right` for the arrow keys
* `pageup` and `pagedown` for Page Up and Page Down
* `home` and `end` for Home and End
* `backspace` and `delete` for the delete keys
* `wheelup` and `wheeldown` for mouse wheel scroll events